**With `"literal": true` in srt, what happens to `~`, symlinks and a trailing `/**`?**

A literal-marked entry in Anthropic Sandbox Runtime (srt) is an object such as `{ "path": "/work/*.env", "literal": true }`, which names a path and is never treated as a pattern. The three cases behave as follows.

`~` and relative paths are resolved exactly as they are for a plain string entry. Symbolic links are followed as for any path without the characters `*`, `?`, `[` or `]`, and a marked allow has no check for them, unlike an unmarked allow with such characters. A `/**` at the end is simply part of the name, so it does not act as a wildcard.